**Getting more than 20 telemetry destinations per page**

Twenty destinations per page is the default page size when you list an organization's telemetry destinations through the Claude API. You can shrink a page to a single destination or grow it to 1,000, which is the ceiling. The setting that controls this on `GET /v1/organizations/telemetry_destinations` (List Telemetry Destinations) is the int32 query parameter `limit`.

```bash
curl "https://api.anthropic.com/v1/organizations/telemetry_destinations?limit=1000" \
    -H 'anthropic-version: 2026-10-21' \
    -H "Authorization: Bearer $ANTHROPIC_API_KEY"
```